The `/tabular-review` skill in Anthropic's corporate-legal plugin checks each `classify` column during its normalization pass. A `classify` column carries an `options` list in the review schema, as in this entry:

```yaml
- id: change_of_control
  label: "Change of Control"
  type: classify
  options: [silent, consent_required, consent_not_unreasonably_withheld, automatic_termination, notice_only]
```

Claude is told to confirm that every value in a cell with the state `answered` appears in that list. Outliers are either re-classified or bumped to `needs_review`, the state meaning that something was found but a human must make the call.